`betaTool()`, the JSON Schema-based helper for the beta tool runner in the Anthropic TypeScript SDK, does not validate the input that Claude generates at runtime. Any validation the tool needs belongs inside its `run` function, as in this `run` property for a tool that adds `a` and `b`:

```typescript
run: async (input) => {
  if (typeof input.a !== "number" || typeof input.b !== "number") {
    return "Both a and b must be numbers.";
  }
  return String(input.a + input.b);
}
```